`sandbox_egress_restricted` is one of two error codes specific to the Claude API's Create Workspace Member endpoint, the POST call that adds a user to a Workspace. It is returned with HTTP status 403 and appears as the value of `error.details.error_code` in the response body. The endpoint's other specific code is `workspace_member_limit_exceeded`, which uses HTTP status 400.